# Questions and Answers: Explaining Your Process So Claude Can Build a Skill

**Do I need a technical background to make a Claude skill?**
No. A skill is a reusable playbook that teaches Claude a workflow, and it can be made in two ways. Writing the files yourself gives you full control over structure and implementation. Creating it through conversation means that you describe the process naturally while Claude takes care of formatting and structure, which makes Skills accessible to anyone.

**What will Claude ask me during that conversation?**
Expect two kinds of question. One kind is about concrete usage: "Can you give examples of when you'd use this skill?" The other is about your process: "What makes output good for this type of work?"

**How much detail should my answers have?**
Picture someone who is capable but unfamiliar with your work, and give enough detail for that person to follow your approach. For a sprint planning skill, that would mean explaining how you calculate team velocity, estimate work and allocate capacity.

**What kinds of process can become skills?**
Skills can record how an organization works, supply specialized expertise that you lack yourself, or work together on complex workflows. Some possibilities:

- An SEO content skill that structures content for search intent while maintaining brand voice.
- A music composition skill that creates original tracks and applies genre conventions.
- A report automation skill that gathers monthly data, applies calculations and generates visualizations.
- Skills for CRM automation or legal contract review.

**Can a skill help me improve another skill?**
Yes. A skill reviewer skill evaluates another skill's effectiveness, suggests improvements to its instructions, identifies missing edge cases and recommends structure changes.